**Q: Fairly new to Go here. Ranging over `AllStreaming` on Claude's tool runner gives me something called `events`. Is that a single event or a bunch of them?**

It's a stream of them. With a runner built by `NewToolRunnerStreaming` in the Go SDK (the tool runner is beta), each pass of the outer `range` yields the event stream for one API call. Ranging over `events` then yields individual events. Both loops also return an `err`, and you check it at both levels:

```go
for events, err := range runner.AllStreaming(ctx) {
	if err != nil {
		log.Fatal(err)
	}
	for event, err := range events {
		if err != nil {
			log.Fatal(err)
		}
		fmt.Println(event)
	}
}
```

A run in which Claude calls a tool involves several API calls, so the outer loop can execute more than once.